**Reading through anthropics/financial-services, my impression is that the ppt-template command is mostly a front end that hands the real work to a separate skill. Is that right?**

That's right. The ppt-template command, part of the financial-analysis plugin in Anthropic's repository, directs Claude to load a skill named ppt-template-creator. The command gives the call in this form:

```
skill: "ppt-template-creator"
```

Loading it brings in the skill's full instructions. Claude is then told to follow the workflow in ppt-template-creator to analyze the user's PowerPoint template and generate a new skill. Two skills are therefore involved: ppt-template-creator, which Claude loads and follows, and the new PPT template skill that comes out of the process.